**What's the recommended safety net so we can't wall ourselves out with Claude's IP allowlist?**

Anthropic recommends selecting a checkbox on the IP allowlist settings page (the feature is in beta). Its label depends on where you are:

- Claude Console: **Allow admins to access this settings page from any IP address**
- claude.ai: **Allow owners to access this settings page from any IP address**

With it selected, an admin (an owner, in claude.ai) can correct the list from any location. From an unlisted address, they reach only the allowlist settings and not the rest of the organization.

There is a tradeoff. Someone who compromises an admin's or owner's session could update the allowlist remotely as well. If your organization has set up the Compliance API, its Activity Feed records allowlist changes for auditing.